An existing script that should block, allow, or log a Claude Code event doesn't need to be rewritten as a mod, the in-process JavaScript or TypeScript kind of extension. Add an entry to `settings.json`, and Claude Code runs it on a lifecycle event. From there it can stop or permit a tool call or prompt, alter a tool call's arguments and result, or give Claude extra context. This mechanism, which may be a shell command, an HTTP request, or a prompt, is a settings hook.